# What Skills Are, According to the Claude Skills Cookbook

The Claude Skills Cookbook is a guide kept in the `skills/` folder of Anthropic's GitHub repository anthropics/claude-cookbooks. Its subject is Claude's Skills feature, applied to three kinds of work: document generation, data analysis and business automation. It teaches two things. The first is how to use the skills built into Claude for creating Excel, PowerPoint and PDF files. The second is how to build custom skills for specialized workflows.

## Definition

In the cookbook's terms, Skills are "organized packages of instructions, executable code, and resources that give Claude specialized capabilities for specific tasks." The definition names three ingredients (instructions, code that can be executed, and resources) and ties each package to a particular job. The cookbook offers the shorthand "expertise packages" and says that Claude can discover and load them dynamically.

## What the packages are for

Four uses accompany the definition. With Skills, the cookbook says, Claude can:

1. Create professional documents in Excel, PowerPoint, PDF and Word formats.
2. Carry out complex data analysis and visualization.
3. Apply workflows and branding that are specific to a company.
4. Automate business processes with domain expertise.

Word appears in this list of document types, although the cookbook's opening summary of the built-in skills it demonstrates names only Excel, PowerPoint and PDF.

## How loading works

Dynamic loading is given a name in the cookbook's list of key features: Progressive Disclosure Architecture. Under this design a skill loads only when it is needed, and the stated benefit is optimized token usage.